Thinking block clearing works in both directions on the Claude API. On a model that strips earlier turns' thinking blocks by default, such as Claude Haiku 4.5, it can be used to keep them. On a model that keeps them by default, such as Claude Fable 5.1, it can be used to remove them. Blocks that are kept count toward the context window like any other input tokens.